# The save-time check on the IP allowlist, and what it leaves untested

IP allowlisting is a beta feature for Claude Platform and Claude Enterprise organizations that admits covered requests only from listed IP ranges. When the list is saved, the settings page compares the address you are using at that moment with the entries, to make sure you aren't about to lock yourself out.

The check looks at one address. It does not test your servers, your teammates, or an address you might use tomorrow, so a list that saves successfully can still be missing a production server. Two pieces of work cover the gap.

**Before saving**, take an inventory of every network: data centers, CI systems, offices, VPNs, proxies, and the workers of any self-hosted sandboxes. Record the public IPv4 and IPv6 addresses of each. Treat home and mobile addresses as unstable, since they can often change without notice.

**After saving**, observe real traffic. A change can need up to 15 minutes to apply, so a request that succeeds right after the save doesn't show that its address is on the list. Monitor applications for 403 `permission_error` responses and add whichever address was missed. Keep watching long enough to see jobs that run only once a day or once a week.

Claude Enterprise organizations need one more step: ask users on each network to confirm that Claude still opens for them. In these organizations a change can take longer to reach connections that are already open, the Office add-ins, and Remote Tools.